**Case study: turning last month's spending into a file**

Marcus uses Personal Finance, the beta feature on Claude's Pro, Max, and Ultra plans in the US that reads linked bank accounts through Plaid, a network that connects apps to banks. In a regular chat he asks, "Where did my money go last month?" Claude reads his accounts and replies with a table.

He then wants the table as a file. Once Claude has used linked accounts in a chat, it may not be able to run code there or work with Word, Excel, PowerPoint, or PDF files. It can still show text and tables and make plain text files, so Marcus asks for a .csv file.

He also shouldn't count on Claude recalling this conversation later. Claude is designed not to save anything from such a chat to memory or to search it afterward, and the chat and its title are left out of his monthly recap.

Before relying on the numbers, Marcus compares the important ones with his bank's app, because Claude can make mistakes and figures can differ from the bank's. Balances can be a day or two old, and an account linked through two logins may be counted twice. While Claude can't read a bank, the spending figures on the Personal Finance page omit that bank, so a budget can show more money left than he has.

Finally, he considers a budgeting artifact for a friend. Artifacts can read the linked accounts of whoever opens them, if that person has Personal Finance and allows Plaid. Any figures in the artifact, including saved ones, would be shown to everyone who opens it, so his own numbers would be visible if they were in it.